**"Not found," yet a colleague can see it**

A catering company's menu assistant logs this response from the Claude Files API, while a teammate insists the allergen sheet is still there:

```json
{
  "type": "error",
  "error": {
    "type": "not_found_error",
    "message": "File `file_011CNha8iCJcU1wXNR6q4V8w` not found."
  },
  "request_id": "req_011CQFYcrRp7mCHLDsAYT8Qt"
}
```

Both people can be right. This 404 has two possible meanings: no file with that `file_id` exists, or the caller doesn't have access to it. The developer should therefore check two things. One is the identifier quoted in the message, compared with the `file_id` that the upload returned. The other is access: files are scoped to the workspace they were uploaded in, so the assistant's API key needs access to that workspace. The error handler shouldn't treat `not_found_error` as proof that the file was deleted.